**Q: I've been filling in scopes for a Zoom Tasks integration, and I figured every task scope comes with an `:admin` twin, creation included. Am I safe to assume that?**

A: Creation is the exception. The granular OAuth scopes reference in the partner-built Zoom plugin for Claude (anthropics/knowledge-work-plugins) lists only `tasks:write:task` for "Create a new task", with no admin variant. The other core Zoom Tasks endpoints do have one:

| Endpoint | Scopes |
|---|---|
| Update task fields | `tasks:update:task`, `tasks:update:task:admin` |
| Delete a task | `tasks:delete:task`, `tasks:delete:task:admin` |
| Get task details | `tasks:read:task`, `tasks:read:task:admin` |
| List tasks | `tasks:read:list_tasks`, `tasks:read:list_tasks:admin` |

Listing tasks and getting one task's details are separate read scopes.